`inference.thinking_binding` set to `false` is the remedy when turns on a self-hosted Claude Managed Agents server fail because the inference provider or model gateway refuses what the setting adds: the `thinking.block_binding` field or the `thinking-binding-controls-2026-08-01` beta. A refusal doesn't always break a turn. In some cases the server resends the call with the field and the beta left out. Switching the setting off has a cost, since models that omit thinking text by default then lose their earlier reasoning with no error.